On Claude Enterprise, only a premium seat on a legacy seat-based plan qualifies for the extra Fable usage that begins November 9, 2026. Standard seats on those legacy plans, self-serve Enterprise plans, and usage-based Enterprise plans are left out, and HIPAA-ready Enterprise plans can't get Fable limit resets (which give back spent Fable usage). Outside Enterprise, both seat types on Team plans qualify, standard and premium, as do Pro, Max, and Ultra plans, while the Free plan does not. These are the eligibility rules of the Claude Fable 5.2 launch offers.